**Reference notes: the three example workflows of the Finance & Accounting plugin**

The README for Anthropic's Finance & Accounting plugin illustrates its commands with three workflows.

**Month-end close (six commands).** Three journal entry runs come first: `/journal-entry ap-accrual 2024-12` for accounts payable accruals, `/journal-entry prepaid 2024-12` to amortize prepaid expenses and `/journal-entry fixed-assets 2024-12` for depreciation. The command also handles payroll and revenue entries, with proper debits/credits and supporting detail. Next are `/reconciliation cash 2024-12` for bank accounts and `/reconciliation accounts-receivable 2024-12` for the receivables subledger; this command checks general ledger (GL) balances against subledger, bank or third-party balances and identifies reconciling items. `/income-statement monthly 2024-12` finishes with a P&L (profit and loss statement) and flux analysis. On the same topics, the `journal-entry-prep` skill covers best practices, standard accrual types, supporting documentation requirements and review workflows, and the `reconciliation` skill covers GL-to-subledger, bank and intercompany methodology with categorization and aging of reconciling items.

**Variance analysis (two commands and a review).** `/variance-analysis revenue 2024-Q4 vs 2024-Q3` measures revenue against the prior quarter, while `/variance-analysis opex 2024-12 vs budget` measures operating expenses against budget. The user then goes through the waterfall analysis and adds context on variances that remain unexplained.

**SOX testing (two commands and a review).** `/sox-testing revenue-recognition 2024-Q4` generates workpapers for revenue control testing, and `/sox-testing procure-to-pay 2024-Q4` tests procurement controls. Afterward the user reviews sample selections and documents test results.